A dropdown in an escape room franchise's back office lets headquarters pick one location and see its logins. Behind it, the developer sends the head office credential along with the chosen location's ID, and the expected login rows don't show up.

The Compliance API Activity Feed records sign-ins, sign-outs, and some setting changes once for the parent organization and adds copies for linked organizations. A key for the parent organization never returns those copies, and filtering by `organization_ids[]` doesn't change that. To read the original activities with that key, the request leaves the filter out:

```bash
curl --fail-with-body -sS \
  "https://api.anthropic.com/v1/compliance/activities?limit=100" \
  -H "x-api-key: $ANTHROPIC_COMPLIANCE_ACCESS_KEY" \
  -H "anthropic-version: 2026-10-21"
```

For the per-location dropdown, the developer switches to a key restricted to the selected organization, because that key returns the copies made for it.